An estimator is pricing a repeat job and hears that some past hours may be the ERP's planned figures posted as if they were real. He needs to find those rows and to know how much weight they will get.

The data-consolidate skill of the Claude for Manufacturing plugin flags such actuals rows with the value `probable_standard` in `actuals_confidence`. The flag does not remove them: they stay in the dataset and are shown. The skill prints the figures that set the flag, and its report names the flag by that exact value, `probable_standard`, so the estimator can locate it on the tab. When he moves on to quoting, the plugin's `quote-build` skill will not rank those rows above a geometry-derived estimate.